An XML format indicator is an XML tag, named in the prompt, that Claude is asked to write part of its response inside. It is one of the particularly effective ways to steer output formatting on current Claude models. An indicator for prose looks like this:

```text
Write the prose sections of your response in <smoothly_flowing_prose_paragraphs> tags.
```

Here the tag's name describes the kind of writing wanted within it.